**Linked billing endpoint table**

Linked billing lets a Claude Platform OAuth app charge Claude API requests to a customer's Claude organization. During its beta, support differs by endpoint:

| Endpoint | Can bill a customer |
| --- | --- |
| Messages API (`/v1/messages`) | Yes, but not with billable code execution |
| OpenAI SDK compatibility (`/v1/chat/completions`) | Yes |
| Message Batches | No |
| Claude Managed Agents | No |

A developer who wants another endpoint supported can ask Anthropic support for it.